**Q: I'm deploying Anthropic's Long-Horizon Coding Agent Demo to Bedrock AgentCore. Since it runs Claude, I assume I need an Anthropic API key in the cloud setup too?**

A: No. In the archived anthropics/riv2025-long-horizon-coding-agent-demo repository, `ANTHROPIC_API_KEY` is a conditional secret: only local runs need it, and runs on Bedrock do not. The demo uses the Bedrock endpoint when `CLAUDE_CODE_USE_BEDROCK` is set to `1`.

The demo's other secret variable, `GITHUB_TOKEN`, is marked as required. It is fetched from AWS Secrets Manager at runtime. Those two are the only variables that the ONBOARDING.md guide marks as secret.